A gap list and a remediation plan with owners and deadlines are what a privacy team gets when it compares a new regulation with its existing policy using Anthropic's privacy-legal plugin, found in the claude-for-legal repository. The plugin describes this task as diffing a new regulation against your policy. Among the capabilities that the cold-start-interview skill lists after setup, this one is run with the following command:

```
/privacy-legal:reg-gap-analysis
```